While sketching an agent for his consulting firm, Kwame gave the top-level agent every capability: searching, writing files and running commands. He now wonders what an agent in a managing role actually needs.

One answer appears in the Multi-Agent Research System, the Python `research-agent` demo in the `anthropics/claude-agent-sdk-demos` repository. Its Lead Agent has a single tool, `Task`, which it uses to spawn subagents, the specialized helper agents that do the hands-on work. The Lead Agent's purpose is to coordinate the research and delegate.

The other tools sit with the subagents. `WebSearch` belongs to the Researcher, `Bash` to the Data Analyst and the Report Writer, and `Skill` to the Report Writer. To follow this design, Kwame would give his coordinator `Task` and move the searching, charting and report writing into subagents.